A database password and a Claude API key both have to reach Kubernetes Secrets before the self-hosted Claude Managed Agents server is installed. These commands put them there:

```bash
source secrets.env
kubectl -n cma-server create secret generic cma-server-db --from-env-file=/dev/stdin <<EOF
PGPASSWORD=$PG_PASSWORD
EOF
kubectl -n cma-server create secret generic cma-server-upstream --from-env-file=/dev/stdin <<EOF
ANTHROPIC_API_KEY=$UPSTREAM_KEY
EOF
```

`PG_PASSWORD` was generated by `openssl rand -hex 32`, and `UPSTREAM_KEY` is your key, typed over the placeholder `sk-ant-...`. Both come from a staging file that is set to `chmod 600` and removed afterward, `secrets.env`.